Whether Claude Code displays a developer's name after in-app Workforce Identity sign-in depends on the ID token that the organization's identity provider issues. Any one of four claims is enough: `email`, `preferred_username`, `upn`, or `unique_name`. Apart from the name, a completed sign-in appears as `signed in` next to the identity provider's host. Enterprise Admin Console administrators confirm this by having the developer run `/status` in Claude Code, where the values sit in the **Google Cloud sign-in** row.